An Owner who wants to begin the guided connection between Claude Code and a GitHub Enterprise Server instance goes to the GitHub Enterprise section under **Organization settings > Git providers**. The next click depends on the current state: **Connect** for a first instance, **Add instance** when one is connected already. The Owner then selects **Set up automatically**. This is available to Team and Enterprise plans.